**`engines` range for a Claude Code plugin: `plugin.json`, the marketplace entry, or both? I want people outside the new range to get an older release.**

Put it in `plugin.json` only, and leave `engines` out of the marketplace entry. The `engines` range states which Claude Code versions a plugin release supports.

The trouble with the entry is that Claude Code applies the entry's range to an earlier release that sets no range of its own. That can exclude the very users the earlier release was meant to serve.

This advice holds for entries with a `github`, `url`, `git-subdir`, or relative-path source. The users also need Claude Code v2.1.323 or later to receive an earlier tagged release.